# Decision guide: which `/workspace` files to save

Going back to an old release of self-hosted Claude Managed Agents can cost some sessions their `/workspace` files. Save the ones that you want to keep, one `.tar` file per session. Three questions shape the work.

**Which operation are you performing?**

- In a database restore, the sessions created since the backup are at risk, so creation time is the test.
- In a redeploy of 0.16.x or earlier, every session that ran after the upgrade is at risk. Its creation date makes no difference.

**Where does the deployment run?**

On Kubernetes, list sandboxes with their session and creation time in the environment's namespace. Google Kubernetes Engine (GKE) uses `sandboxes` instead of `sandboxclaims`.

```bash
kubectl -n cma get sandboxclaims -o 'custom-columns=NAME:.metadata.name,SESSION:.metadata.labels.anthropic\.com/session-id,SANDBOX:.status.sandbox.name,CREATED:.metadata.creationTimestamp'
```

Take the value in the `SANDBOX` column, or `NAME` on GKE, and copy from the `worker` container:

```bash
SANDBOX=<sandbox-name>
kubectl -n cma exec "$SANDBOX" -c worker -- tar -C /workspace -cf - . > "$SANDBOX.tar"
```

With Docker Compose, a session's workspace is a volume called `<project>-ws-<session-id>`. The first command below lists these volumes, and the second shows when one was created:

```bash
docker volume ls --filter label=cma-server.workspace=true
docker volume inspect <name>
```

**How will you open the archives?**

Confirm with `tar -tf` that each archive lists the expected files. The contents are untrusted because an agent wrote them. Extract them into an empty directory, and make sure `git` does not run there, whether you type it or an editor or shell prompt calls it.